Code execution, web search and web fetch make up a group of Anthropic-provided Claude API tools known as server-side tools. Each of them runs entirely on Anthropic infrastructure. A developer's part is to declare the tool in `tools`, and Claude handles the rest. Client-side tools such as bash differ on this point, because their calls have to be executed by the developer's own harness, the application code that handles Claude's tool calls.